# Worked example: a `docx` document with styled headings and one-inch margins

The task is to generate a Word file in Node.js with a 12pt Arial default, customized headings that work in a table of contents (TOC), and standard margins. The values come from the "DOCX Library Tutorial" (`docx-js.md`) in the Resume Generator demo of Anthropic's `claude-agent-sdk-demos` repository.

```javascript
const doc = new Document({
  styles: {
    default: { document: { run: { font: "Arial", size: 24 } } },
    paragraphStyles: [
      { id: "Heading1", name: "Heading 1", basedOn: "Normal", next: "Normal", quickFormat: true,
        run: { size: 32, bold: true, color: "000000", font: "Arial" },
        paragraph: { spacing: { before: 240, after: 240 }, outlineLevel: 0 } },
      { id: "Heading2", name: "Heading 2", basedOn: "Normal", next: "Normal", quickFormat: true,
        run: { size: 28, bold: true, color: "000000", font: "Arial" },
        paragraph: { spacing: { before: 180, after: 180 }, outlineLevel: 1 } }
    ]
  },
  sections: [{
    properties: { page: { margin: { top: 1440, right: 1440, bottom: 1440, left: 1440 } } },
    children: [
      new Paragraph({ heading: HeadingLevel.HEADING_1, children: [new TextRun("Heading 1")] })
    ]
  }]
});
Packer.toBuffer(doc).then(buffer => fs.writeFileSync("doc.docx", buffer));
```

**Default font.** `styles.default.document.run.font` makes Arial the default. Sizes are double the point value, so 24 means 12pt, 28 means 14pt and 32 means 16pt.

**Headings.** The IDs "Heading1" and "Heading2" exactly match Word's built-in styles, which is what makes these definitions override them. A paragraph marked `HeadingLevel.HEADING_1` picks up "Heading1", and one marked `HeadingLevel.HEADING_2` picks up "Heading2".

**Outline levels.** Each heading style carries an `outlineLevel`, 0 for the first level and 1 for the second. The tutorial includes it to ensure that the TOC works correctly.

**Margins.** Each entry of `sections` sets its margins under `properties.page.margin`. A value of 1440 is 1 inch, which the tutorial calls standard.

**Saving.** `Packer.toBuffer` produces the buffer that is written to `doc.docx`. Browser code would call `Packer.toBlob(doc)` and add download logic instead.